**Reading one entry of an inherited workspace response, line by line**

This Python SDK call to the Claude Rate Limits API lists all the limits that apply to a workspace. The default client reads the Admin API key from `ANTHROPIC_API_KEY`, and the loop fetches further pages automatically.

```python
import anthropic

client = anthropic.Anthropic()

rate_limits = client.organization.workspaces.rate_limits.list(
    "wrkspc_01JwQvzr7rXLA5AGx3HKfFUJ",
    include_inherited=True,
)

for entry in rate_limits:
    print(entry.group.type, entry.models)
    for limit in entry.limits:
        print(f"  {limit.type}: {limit.value} ({limit.source.type})")
```

For the group whose `display_name` is Claude Opus 5.5, the output could be:

```
model_group ['claude-opus-5-5', 'claude-opus-5-6']
  requests_per_minute: 1000 (workspace)
  input_tokens_per_minute: 500000 (workspace)
  output_tokens_per_minute: 800000 (organization)
```

The first line identifies the group. With inherited values included, a group is listed when it applies to the workspace and has an organization-level value, and no override is needed. A model group applies if the workspace can access at least one of its models, so access to Claude Opus 5.6 alone would bring in this entry.

Three limiter types follow, each printed once. The list covers every type for which the organization has a value on this group, along with any type the workspace overrides. Where the workspace has stored its own value, that override is shown, and the organization's value fills in the rest. This is why a single entry can contain both kinds.

The word in parentheses is `limit.source.type`. `workspace` marks the first two values as stored overrides. `organization` marks 800,000 output tokens per minute as inherited, and in the JSON response that limit's `value` and `org_limit` are both `800000`.